A food-delivery company wants its courier-routing agents back on the server version it ran last spring, 0.17, and the operator asks what will break. Today those agents get their own OAuth tokens for a mapping tool.

That per-agent access comes from workload authorization grants (WAG), a beta feature of self-hosted Claude Managed Agents. The server signs a short-lived JWT for the agent and trades it at an authorization server for an access token. Release 0.17 and earlier releases don't have grants, which affects two places:

- **Server configuration.** With `agent_identity.wag` set, the old release can't start.
- **Client requests.** The old release refuses the `self-hosted-2026-12-01` beta on environment and skill requests, so have clients stop sending it.

On a release with grants, adding a `wag` credential is the request that needs that beta. Save the API's record of each active `wag` credential before rolling back.